A marketing data team uses Claude in Slack purely for BigQuery. Their admin allowed all Google API hosts at setup, and now signed download links from a vendor get rejected and large Go modules fail to install.

Since Claude never needs the team's Google identity for Cloud Storage, the admin can take that host off the connection. In Claude Tag's federated agent access, Agent Proxy adds the Google Cloud connection's token to requests on its **Allowed hosts**, so Google checks the identity's access instead of a signed URL's signature (current behavior, may change).

The change has two steps:

1. In the **Edit connection** dialog, list only the other Google hosts that Claude needs, such as `bigquery.googleapis.com`.
2. Allow `storage.googleapis.com` without a credential.

Claude can then download Go modules and signed URLs from that host.